Channel members can shape how Claude behaves in their own Slack channel, provided they also belong to the Claude organization and `Channel member edits` isn't set to `Block`. They have two things to set, `Channel instructions` and `How Claude participates`, both on a page specific to the channel. Reaching it means looking at the bottom of any Claude Tag reply, where a footer always appears, and selecting Configure. That link opens the channel's page everywhere except in Grid-shared channels.